Priya, a backend lead, has already signed in to Sentry from Claude Code, and she is puzzled that setting up a morning bug report asks her to approve access a second time. In the Sentry triage quickstart in Anthropic's claude-quickstarts repository (`managed-agents/sentry`), the two authorizations are deliberate.

The first belongs to the Sentry plugin for Claude Code. It is Claude Code's own MCP OAuth, entered through `/mcp`, and the guided setup uses it to list her orgs and projects and confirm the target with her. Claude Code owns that credential and does not expose it.

The second is for the scheduled Claude Managed Agent that produces the report. It is an `mcp_oauth` credential kept in a vault, Anthropic's store for the agent's credentials, and Anthropic refreshes it. Priya approves both because each one serves a different owner.